`StopReason` is a Claude Messages API type with eight possible string values. The one-line definition in the reference names `"end_turn"`, `"max_tokens"` and `"stop_sequence"` and then says "5 more". The complete set, in the order that the reference gives, is:

```
"end_turn"
"max_tokens"
"stop_sequence"
"tool_use"
"pause_turn"
"refusal"
"model_context_window_exceeded"
"schema_enforcement_failed"
```